**Troubleshooting: compaction returned 200 but `content` is empty**

*Applies to:* on-demand compaction on the Claude API (beta `compact-2026-09-04`), where a request with `"compaction": {"type": "summarize"}` asks for a summary of earlier messages.

*Symptom:* the request succeeds at the HTTP level, yet there is no `compaction` block to put into the history.

*Cause:* the summary could not be written. This outcome is not reported as an error status. The API answers 200 with empty `content`, and `stop_reason` holds the value from the underlying summarization call. A successful compaction would have shown `stop_reason: "compaction"`.

*Diagnosis:* five values are possible.

| `stop_reason` | Meaning |
|---|---|
| `max_tokens` | The summary was cut off. |
| `model_context_window_exceeded` | The summarization prompt had no room. |
| `refusal` | The summarization call ended in a refusal. |
| `tool_use` | The summarization call ended in tool use. |
| `end_turn` | The call finished without text. |

*Fix:* resend with more room or with fewer messages, whichever the reason points to. A cut-off summary calls for a larger `max_tokens`. The baseline is 16,000 or more; a streamed request should use 64,000 when effort is `xhigh` and the model's output limit when effort is `max`. A full context window points toward fewer messages, which should still be exactly the `messages` of some request already sent. Continuing without a summary is also allowed.

For `tool_use` or `end_turn`, check any custom `instructions`. They take the place of the server's whole summarization prompt, so they must themselves say to produce text only and make no tool call. A blank `instructions` value is treated as if the field were absent.